A staff engineer opens the instruction file that Claude Code loads for her company's shared repository and finds years' worth of additions from many teams. Nobody has deleted anything.

Anthropic warns about this pattern in its June 18, 2026 article on steering Claude Code. In a shared repository, CLAUDE.md grows like any unowned config file: every team appends its own instructions and nothing gets removed. Every line loads into every session for every engineer, relevant or not, which consumes tokens and dilutes adherence to the instructions that actually matter.

Anthropic's advice as the file grows is to move content to places where it loads only when relevant. Team-specific conventions go into path-scoped rules (files in `.claude/rules/` with a `paths` field), and procedures go into skills (folders in `.claude/skills/` whose full body loads on invocation).